Sessions in a text-based role-playing game run for hours. The developer tracks conversation length with a counter and makes a hand-written "summarize the story so far" call whenever it climbs too high.

Claude Platform offers compaction, the summarizing of older conversation, in two forms that differ in what triggers them. Threshold compaction is automatic: when the conversation reaches a token threshold, the Claude API summarizes older context inside the request. It takes over the job of the counter and the extra call.

On-demand compaction is a Messages API feature. It replaces the earlier messages with a summary that Claude writes when the application asks for one. If the game should condense its history at a moment it picks, such as the end of a chapter, on-demand compaction gives the application that timing.